Forty individual scores sit in Omar's terminal after he tests a prompt that writes product descriptions. His lead asks how the prompt performs overall, and Omar has no single answer.

Claude Academy's course on Claude with Google Cloud's Vertex AI recommends averaging the scores after all test cases have run. The average is an objective metric for the prompt's performance and a concrete number to focus on improving. In Python:

```python
from statistics import mean

def run_eval(dataset):
    results = []
    for test_case in dataset:
        result = run_test_case(test_case)
        results.append(result)

    average_score = mean([result["score"] for result in results])
    print(f"Average score: {average_score}")

    return results
```

Here `run_test_case` runs the prompt on one test case, grades the output and returns a dictionary containing `"score"`. Omar reports the printed average.